A property-listing site has `claude-sonnet-4-6` clean up HTML templates on disk. Its cost spreadsheet came from a sister project on `claude-opus-5-6` and reserves 974 extra input tokens for file editing, and the developer wants to know whether that figure carries over.

It does not. The overhead of the text editor tool, which gives Claude view, create and edit access to files through Claude Platform's Messages API, depends on the model. With `text_editor_20250728`, Claude 4.6 and earlier models take 745 additional input tokens beyond the base tokens, and `claude-sonnet-4-6` belongs to that group. The 974 figure applies to Claude 4.7 and later models and to Claude Mythos Preview.

The developer changes the cell to 745, which is 229 tokens lower, and prices it at the model's standard input token rate. A later move to Claude 4.7 or newer would bring the 974 figure back.